Biomni, the Claude-based biomedical agent, grew out of what its Stanford creators observed among their colleagues. They saw researchers spending 80% of their time on repetitive tasks: searching literature, preprocessing data and adapting protocols. Meanwhile, critical insights remained buried in datasets whose volume humans could not process. The team concluded that the field needed an AI agent able to handle the full spectrum of research tasks autonomously.